Consider a Bundle attached to an entire Enterprise Grid. Through the Claude Tag API, a beta for Claude Enterprise organizations only, a script can delete the Bundle's credentials, but other edits have to happen in claude.ai. The same limit can come from an attachment to a project, an environment, the organization, a member's account or a member's one-to-one chat with Claude. A change request is refused whether or not it would alter anything, with status `400` and the error code `bundle_attachment_not_supported`.